A user may go looking for a "Web search" switch in a Claude chat and find none, yet still see Claude search the internet when a search would help. That combination is expected for anyone who has the new Claude experience, which has no web search toggle. Nothing needs to be switched on per chat there. Web search itself is limited to supported models, including Fable 5.2, Opus 5 and Haiku 5.5.